Structured JSON, rather than noisy text, is the output format that one Claude marketplace listing promises for web query results. The listing states: "Each query is routed to the right sources and returned as structured JSON instead of noisy text." The product making this claim is Nimble, a connector that offers AI agents real-time web search and extraction.